# Authentication in the Zoom Windows Meeting SDK

Anthropic's knowledge-work-plugins repository on GitHub contains a Zoom plugin under `partner-built/zoom-plugin`. It is a Claude plugin for planning, building and debugging Zoom integrations. Its meeting-sdk skill includes a guide titled "Authentication Flow Pattern", which explains how to authenticate with the Zoom Windows SDK using JWT tokens.

The guide starts from one rule: authentication is the first required step before joining meetings. For Meeting SDK apps, the SDK uses JWT (JSON Web Token) authentication, so the app must hold a token before it can do anything in a meeting.

Authentication itself follows a fixed order. The app initializes the SDK with `InitSDK`, creates the auth service with `CreateAuthService`, and attaches an event listener with `SetEvent`. It then calls `SDKAuth` with the JWT token, processes Windows messages, and waits for the `onAuthenticationReturn` callback. One optional step fits directly after `InitSDK`: the app can register a Network Connection Handler for proxy detection and wait for `onProxyDetectComplete()` before it continues.

Being authenticated does not put the app in a meeting. The guide lists further steps: call `CreateMeetingService`, join or start the meeting, and wait for the `MEETING_STATUS_INMEETING` callback. Only after that status arrives is it safe to use controllers such as `GetMeetingAudioController`. The required path therefore has two waits, one for the authentication result and one for the in-meeting status, and the optional proxy step adds a third.